**Q: What does the image-inlining helper for MCP-app widgets do on a timeout or a bad response?**

The `toDataUrl` helper in the `build-mcp-app` skill of Anthropic's `mcp-server-dev` plugin returns `undefined`, and the tool handler then keeps the original URL. The helper fetches with `AbortSignal.timeout(5000)`, takes the MIME type from the response's `content-type` header (defaulting to `image/jpeg`), and on success returns a base64 `data:` URL:

```ts
async function toDataUrl(url: string): Promise<string | undefined> {
  try {
    const res = await fetch(url, { signal: AbortSignal.timeout(5000) });
    if (!res.ok) return undefined;
    const buf = Buffer.from(await res.arrayBuffer());
    const mime = res.headers.get("content-type") ?? "image/jpeg";
    return `data:${mime};base64,${buf.toString("base64")}`;
  } catch {
    return undefined;
  }
}

// in the tool handler
const inlined = await Promise.all(
  items.map(async (it) =>
    it.thumb ? { ...it, thumb: await toDataUrl(it.thumb) ?? it.thumb } : it,
  ),
);
```

The `?? it.thumb` expression is what preserves the original address when inlining fails.